**Q: What is Wondr Health, and who can actually use its program?**

Wondr Health is a digital health startup based in North America. It runs a behavior-based weight management program, and people reach it through work: the program is offered to employees as part of their employer-sponsored benefits plan. Three elements make it up. There is a structured curriculum, there are human coaches who guide participants, and there are accountability tools, all combined with the aim of making lasting change possible. Wondr Health appears in an Anthropic customer case study because it worked with the engineering firm Blank Metal to build Wonda, an AI coaching layer powered by Claude through Amazon Bedrock.